**Q: I keep trying `SpendLimits.New` in Go and it won't compile. `Update` doesn't exist either. How am I supposed to put a spend limit in place?**

Use `Set`. In the Anthropic Go SDK, the beta `client.Beta.Organization.SpendLimits` service has four methods of its own: `Get`, `List`, `Delete` and `Set`. It has no `New` and no `Update`, which explains the compile errors.

```go
var params anthropic.BetaOrganizationSpendLimitSetParams
// fill in params
limit, err := client.Beta.Organization.SpendLimits.Set(ctx, params)
```

`Set` takes a context and an `anthropic.BetaOrganizationSpendLimitSetParams` value, with no spend limit ID as a positional argument. It sends POST /v1/organizations/spend_limits and returns `(*anthropic.BetaSpendLimit, error)`, so `limit` is a pointer to the spend limit object.